Before restarting self-hosted Claude Managed Agents servers to move their model calls onto a gateway you operate, check what that gateway strips from Claude API requests. A model's ability to hold on to its earlier thinking depends on two things getting through. One is the complete `anthropic-beta` header, not a part of it. The other is the request field `thinking.block_binding`. Set the gateway up to forward both.